Cleanup is the last item on a print shop's migration list. The replacement deployment linking Claude to the order-queue server has passed its test, and the developer wants to delete the old one and ask an admin to revoke the old certificate authority (CA) right away.

For an MCP tunnel in Claude Enterprise, the end of a certificate option change has a fixed order. She first moves any added Docker Compose hosts to the second install, because they still use the first install's CA. Then, unless she removed it early, she removes the first install, using that install's own name and directory rather than the new one's.

Revocation is conditional. An Owner, meaning an Owner or Primary Owner, revokes the first install's CA only if nothing else uses it. Revoking a CA that is in use makes requests fail.